A hobbyist building a Claude Code mod for her recipe website edits the code, sees a `reload failed` line, and starts guessing at causes. The line itself tells her where to look, since it ends with a reason, in either of these forms:

```
reload failed, the previous version stays loaded: <reason>
reload failed: <reason>
```

She fixes exactly what that reason names and saves her change. She doesn't have to infer success from the mod's behavior: Claude Code shows a `reloaded` line when the mod loads. Until that line appears, she holds off on `/reload-plugins` in the first case, because a change that still fails during a reload of all plugins unloads the last working version.